**What Claude Tag Activity Feed events say about plugins**

Claude Tag Activity Feed events include one that a plugin change records. The change in question is to the plugins of a Claude Tag Bundle, which gives Claude tools in the Slack channels and workspaces it's attached to and can load plugins into Claude's sessions. Bundle plugins are managed with the Claude Tag API, which is in beta and available to Claude Enterprise organizations only. To learn which event a plugin change records, look it up among the Activity Feed events.